People who have never written code can be the audience for Claude when a company ships it within its own product. A Code with Claude London session on building AI-native at enterprise scale featured one such case. Its description contrasts this route with Delivery Hero's agent for merging pull requests and Doctolib's governance of Claude Code, and it names monday.com as the company delivering Claude in-product to those non-coding users.